Hiding a folder such as `/srv/keys` from shell commands in a Claude Desktop Code session takes two things: the sandbox that Claude Desktop turns on must be running, and the folder must be named by its full path, as in `Read(//srv/keys/**)`. In other situations, certain commands can read the denied file with no prompt at all, although Claude's file tools remain subject to the rule. This partial coverage of shell commands is how a `Read(…)` rule behaves when an administrator places it in `disabledBuiltinTools`.